**If I flip `safeguards_storage` to `internal`, my workspace stays on Enterprise Frontier Safeguards and just switches storage instantly, right?**

Neither assumption holds. In the Enterprise Frontier Safeguards (EFS) beta, using the Admin API to set a workspace's `inference_data_privacy.safeguards_storage` to type `internal` takes that workspace off EFS. A workspace that stops sending Sealed Safety Data to your customer-owned Amazon S3 bucket leaves EFS.

The timing is delayed too: a detach, like an attach, doesn't take effect right away. After the change does take effect, the workspace's new Sealed Safety Data goes to Anthropic-managed storage. There is one exception, which is a workspace that returns to Legacy Zero Data Retention (ZDR).